`unavailable` is the type Claude API cache diagnostics uses when `model`, `system` and `tools` match the previous request but some other prompt-affecting parameter differs. Those parameters are `tool_choice`, `thinking`, `context_management`, `output_config`, `output_format` and the set of active `anthropic-beta` headers. None of them has a `*_changed` type of its own. To avoid this outcome, leave all of these parameters at the same values for as long as the cached conversation lasts.